# Worked Example: A $25 Session Cap, Raised to $40

A developer wants a Claude Managed Agents session (beta `managed-agents-2026-04-01`) to spend no more than $25.00. The feature for this is the session budget, a hard spend cap supplied in the body of `POST /v1/sessions`.

The first step is converting dollars. The `amount` field counts minor units, which are cents, and it is written as an integer string. Twenty-five dollars is 2,500 cents, so the value is `"2500"`.

```bash
HEADERS=(
  -H "Content-Type: application/json"
  -H "x-api-key: $ANTHROPIC_API_KEY"
  -H "anthropic-version: 2026-10-21"
  -H "anthropic-beta: managed-agents-2026-04-01"
)

curl -X POST https://api.anthropic.com/v1/sessions \
  "${HEADERS[@]}" \
  -d '{
    "agent": { "type": "agent", "id": "agent_abc123" },
    "environment_id": "env_abc123",
    "async_tools": { "type": "enabled" },
    "budget": {
      "type": "limit",
      "max_list_cost": { "amount": "2500", "currency": "USD" }
    }
  }'
```

As the name `max_list_cost` indicates, spending is measured at list prices. USD is the only supported currency.

Suppose the job turns out larger than planned and the work pauses at `budget_reached`. The developer decides that $40.00 is acceptable, which is `"4000"` in cents, and posts the new cap to the session's own URL, with `$SESSION_ID` holding the ID returned at creation:

```bash
curl -X POST https://api.anthropic.com/v1/sessions/$SESSION_ID \
  "${HEADERS[@]}" \
  -d '{ "budget": { "type": "limit", "max_list_cost": { "amount": "4000", "currency": "USD" } } }'
```

One condition governs the update: the new figure has to be greater than the list cost consumed so far. Provided the session has used less than $40.00, `"4000"` satisfies it. Once the update is accepted, the work that was paused at `budget_reached` resumes. The same request shape also lowers a cap, subject to the same condition.